# Design review: one client library for hosted and self-hosted Claude Managed Agents

**Proposal.** Build a single internal library over the SDK that can target either the hosted service or a self-hosted Claude Managed Agents server.

**Why it's feasible.** Both deployments share routes, the event stream, and the error format, so the SDK works with each. The reviewers still asked for a check against self-hosted-only features, missing hosted features, changed behavior, and features behind a server setting. They also noted that web tools and fast mode depend on the inference provider.

**Changes requested for the self-hosted path:**

1. *Accept forwarded metadata at creation only.* Our server forwards session metadata keys to obtain short-lived gateway tokens. Those keys have to be set when the session is created, and a later update that adds, changes, or removes one returns `400`. The library's update function should reject such edits early.
2. *Split tool approvals.* The draft batches approvals into one request. A self-hosted server returns `400` if a `user.tool_confirmation` event is sent with another confirmation, a message, or a tool result, so each confirmation goes alone. The exception is a session with async tools.
3. *Don't assume Anthropic-signed grants.* Workload authorization grants that Anthropic signs aren't available. The server acts as its own token issuer, and we have it sign a token for each agent.
4. *List server prerequisites for callers.* Creating an `environment_variable` credential requires environment variable credentials to be set up. Creating a session with a `github_repository` resource requires Git repositories to be set up. Both are off on a fresh install, and the administrator should enable them before any agents that use them are created.